When CI reports a result on code you have been debugging with Claude Code, that event is most useful in the session that already has your files open and remembers the problem. The same holds for webhooks from error trackers, deploy pipelines, and other external services. Routing them into your open local session is the webhook receiver use of channels, a research preview feature that requires claude.ai or Console API key authentication and isn't offered on Amazon Bedrock, Google Cloud's Agent Platform, or Microsoft Foundry.